**Q: Odd one. I started Claude's reply for it with "The answer is (" as the last assistant message in a Messages API call to Claude Opus 4.5, and all I got back was `C`. Did the API drop half the sentence?**

Nothing was lost. That last `assistant` message is a prefill, and the response to a prefilled request contains only the continuation. Your own opening text isn't repeated in `text`. To rebuild `The answer is (C`, concatenate the two parts yourself, as in this Python code:

```python
prefill = "The answer is ("
message = anthropic.Anthropic().messages.create(
    model="claude-opus-4-5-20251101",
    max_tokens=1,
    messages=[
        {"role": "user", "content": "What is Latin for ant? (A) Apoidea, (B) Rhopalocera, (C) Formicidae"},
        {"role": "assistant", "content": prefill},
    ],
)
text = next(block.text for block in message.content if block.type == "text")
print(prefill + text)
```

Prefills work on Claude 4.5 and earlier models that aren't retired on your platform.